**Collecting a GitHub username through an MCP form**

To get a user's GitHub username, a Model Context Protocol (MCP) server on version 2026-07-28 can have the client present a form. The server supplies the text to show in `message` and an object schema in `requestedSchema` with a string property `name` listed under `required`. Sent with `"mode": "form"`, this is a form-mode `ElicitRequest` using the method `elicitation/create`:

```json
{"method": "elicitation/create", "params": {"mode": "form", "message": "Please provide your GitHub username", "requestedSchema": {"type": "object", "properties": {"name": {"type": "string", "title": "GitHub Username", "description": "Your GitHub username"}}, "required": ["name"]}}}
```